A plant manager receives a customer complaint about a shipped lot and asks what will happen, in order, if the team works it through with Claude.

The `inspection-to-capa` skill in Claude for Manufacturing has seven steps:

1. An inspection result or a suspect lot starts it.
2. Write the nonconformance.
3. Search history for the same problem.
4. Read prior tickets, inspection data and production history together on one timeline.
5. Propose ranked candidate causal chains.
6. Draft the 8D, the eight-discipline report.
7. Produce the customer-facing pack with a redaction pass.

A customer complaint is a valid starting finding. So are inspector notes, an inspection export and an operator report. The manager can supply the finding in conversation, through Microsoft 365, or by pasting it.